# Design note: shared limits in a fan-out session on Claude Managed Agents

**Context.** A primary agent splits a large research job into parts and delegates them to one subagent definition. The design uses a multiagent session in Claude Managed Agents (beta), in which each agent works in a session thread.

**One agent, many threads.** The primary thread's agent may call several copies of the same subagent. Each copy has its own thread, and all are tied to a single `agent`. Our bookkeeping therefore keys on thread IDs, because the agent's name doesn't tell the copies apart.

**Thread ceiling.** At any moment a session can have 25 child threads at most. A copy that has gone idle still occupies a slot until it is archived, so we archive finished copies before delegating further parts. The primary thread is outside the count. Advisor consultation threads and the threads of a workflow run are exempt.

**Spending.** A session budget is one cap that all threads draw from, so adding copies doesn't add budget. The amount is written in cents: "500" means $5. The cost of each thread is calculated at the model that served that thread. When the cap is reached, threads pause independently of one another, and our monitoring doesn't assume that they stop together.

**Retention.** Sessions are stateful resources, and transcripts remain until we delete them. Archiving frees a thread slot, and transcript cleanup is planned separately as a deletion step. Managed Agents isn't eligible for zero data retention (ZDR). The one exception is self-hosted Managed Agents under Legacy ZDR.